Typing "please keep going" does nothing. A genealogy site lets hobbyists run an agent over family records with a spending limit per search, and one search froze partway. The developer wired a button to send another chat message, but the agent stays still.

On Claude Managed Agents, the session's last `session.status_idle` event explains it: a `stop_reason.type` of `budget_reached` means the session hit its spend cap and paused. The state is not terminal, yet no event can resume it. A `user.message` won't, and a `user.interrupt` sent during a budget pause is accepted and ignored.

Two paths remain. To carry on, change the session's `budget` (typically by raising it) or remove it; the amount is in cents, so "500" is $5. Otherwise, treat the session as done and break out of the event loop. The site's button should therefore trigger a budget update, not another message.